What should an application do next after a classifier refuses one of its requests to Claude Fable 5.2? The pattern Anthropic points to is sending the request again on another Claude model in place of `claude-fable-5-2`. This retry is known as fallback. Developers can learn how to handle classifier refusals and carry out the retry from the documentation page named Refusals and fallback.